A developer fetching a Zoom webinar's SIP URI and passcode might expect a `read` scope from the endpoint's name, "Get a webinar SIP URI with passcode". The Zoom plugin's granular OAuth scopes reference, in the anthropics/knowledge-work-plugins repository, lists a write scope instead. It gives two forms and omits any `:master` form:

```
webinar:write:sip_dialing
webinar:write:sip_dialing:admin
```